**What do I send to get page 2 of a project's attachments?**

The response from Claude's Compliance API includes a `next_page` value. It's an opaque token, so pass it back unchanged as the `page` query parameter. List projects works the same way. Both need a Claude Enterprise Compliance Access Key with `read:compliance_user_data`.

```bash
curl --fail-with-body -sS -G \
  "https://api.anthropic.com/v1/compliance/apps/projects/claude_proj_01KGp4eZNug9ri4kE35RSppq/attachments" \
  -H "x-api-key: $ANTHROPIC_COMPLIANCE_ACCESS_KEY" \
  -H "anthropic-version: 2026-10-21" \
  --data-urlencode "page=$NEXT_PAGE"
```

Here `$NEXT_PAGE` holds the token from the previous response. Repeat until `has_more` is `false`. Chats and the Activity Feed paginate differently, with `first_id`/`last_id` cursors, so a shared client needs separate handling for the two schemes.